Clean, community-adopted code that matches the company's own best practices was the goal Agemo set for the AI workflow builder in its CodeWords automation platform, according to co-founder Osman Ramadan. Code generation capability was the reason Agemo chose Claude, and Ramadan said the agentic architecture was built around that model. The builder that came out of this design is named Cody.